**Handling `403 insufficient_scope` in the MCP Inspector**

When a server answers the MCP Inspector web client with `403 insufficient_scope`, the Inspector can either begin step-up authorization or simply surface the error. Which of the two happens is configurable for each server. Open that server's Server Settings, go to OAuth Settings, and set the option called **Insufficient-scope response**.